A student named Tomás clones a Go project hoping to restyle its browser page, but he cannot find the page's editable code in the folder, only a compressed file.

He has opened anthropics/anthropic-cli, the repository of `ant`, the official CLI for the Claude Platform. The file he found, `internal/sessions/web/viewer/viewer.html.gz`, is the viewer served by `ant beta:sessions connect --web`. It is a prebuilt build of the Console session viewer, and it is vendored, meaning copied into the repository ready-made, as an opaque artifact. The code it was built from is not part of anthropics/anthropic-cli, which is why his search turns up nothing to edit.

The file is kept gzipped and is embedded into the `ant` binary as-is. Updating the viewer in this repository means putting a newer build in place of `viewer.html.gz`.